**Worked example: scoring ribosome stalling on page 1**

Under the Optimization Function Selection skill in Anthropic's bio-research plugin, Claude is told to deliver a 2-page Impact Assessment Document, with Framework and Scoring on page 1 and Communication and Alignment on page 2. The skill's ribosome stalling example fits the page 1 template as follows.

**Categorize the project.** The available types are Basic Science, Technology Development, Invention and Custom, and the chosen type needs a rationale. Ribosome stalling is basic science.

**Name and define the axes.** Page 1 asks for an X-axis metric and a Y-axis metric, each with a definition. In this example X is generality and Y is learning. The template's extra rationale, on why standard metrics don't fit, is filled in only for a custom metric, so it does not apply here.

**Score each axis.** Scores are Low, Medium or High. The skill rates ribosome stalling HIGH on generality because translation is universal. Learning is MEDIUM, as the work concerns the mechanism of one quality control system. In a completed document, each score carries evidence, comparable projects or benchmarks, and key PubMed papers.

**Run the overall check.** Three yes-or-no items ask whether the project scores on at least one axis, whether the justification is strong, and whether it aligns with the user's values. For ribosome stalling, the skill concludes that being high on generality alone amounts to substantial impact.

**Plot it.** The page ends with a two-axis plot that marks the project and includes reference projects for context.

The skill's suggested wording for this project is "Updates our understanding of translation quality control."